Page 2 of the S&P Global earnings-preview-beta report template (anthropics/financial-services) follows its estimates table with three lists. Key Metrics Beyond Headline EPS has 3-5 items and should be specific with numbers. Themes to Watch has 3-5 forward-looking themes, each 1-2 sentences at most. Recent News & Developments has 3-5 material items from the last 60 days, each with a date, a headline and a one-line impact assessment, and it is followed by the credit "Source: Kensho".